Multilingual support, Claude's ability to work across languages, is marked stable on seven platforms: the Claude API, Amazon Bedrock, Amazon Bedrock (bedrock-runtime), Claude Platform on AWS, Claude Models on Google Cloud (Anthropic managed), Claude Models on Google Cloud (Google managed) and Microsoft Foundry. Its supported models include `claude-fable-5-2`, `claude-mythos-5-2`, `claude-opus-5-6`, `claude-sonnet-5-6` and `claude-haiku-5-5`. Earlier models are supported too, among them `claude-haiku-4-5-20251001`, `claude-sonnet-4-6` and `claude-opus-4-5-20251101`.